**I thought `acceptEdits` mode in Claude Code lets every file edit through, but it stopped to ask me about `.npmrc`. Bug?**

It isn't a bug. Claude Code 2.1.160 (June 2, 2026) changed `acceptEdits` mode so that it prompts before writing build-tool config files that grant code execution. The examples named for that release were `.npmrc`, `.yarnrc*`, `bunfig.toml`, `.bazelrc`, `.pre-commit-config.yaml` and `.devcontainer/`. That list is illustrative and not complete, so other config files of the same kind can also bring up a prompt. On 2.1.160 or later, expect `acceptEdits` to pause for your approval when Claude is about to write one of these files.